Picture a desktop agent that runs on Amazon Bedrock with Claude Sonnet 5.5 and is then redeployed against the Claude API. If it declares `computer_20251124`, the request that Bedrock accepted now comes back as a 400. Google Cloud rejects it in the same way, and Claude Opus 5.5 shows an identical split. On those two platforms the only computer use form that these two models take is the computer toolset, whose type is `computer_toolset_20260801` and which needs no beta header.